**Why `"ok"` is a poor answer to a create call**

When an MCP tool creates something and replies with just `"ok"`, Claude is left with no identifier and so has no way to refer to the new item. Bare success messages of this kind are one of three discouraged return values; raw HTML and unfiltered API responses running to megabytes are the other two. The list is the "Don't" half of the return-shape advice in the `build-mcp-server` skill's tool-design reference, from the `mcp-server-dev` plugin in anthropics/claude-plugins-official.